While building a picker that shows users which actions a connected server offers, Kwame reused his generic labelling helper: show the friendly title if there is one, otherwise show the identifier. Some tools now appear under raw identifiers although their authors did supply a readable label. The helper skips a step that the Model Context Protocol (MCP) 2026-07-28 schema defines for tools. For a `Tool`, the display name is chosen in this order: `title`, then `annotations.title`, then `name`. The general MCP rule falls back from `title` straight to `name`, and `Tool` is the exception. For the definition below, Kwame's client should display "Resource Finder":

```json
{
  "name": "find_resource",
  "inputSchema": { "type": "object" },
  "annotations": { "title": "Resource Finder" }
}
```

Everything in `annotations`, its `title` included, is a hint that may not describe the tool faithfully, and clients should never base tool use decisions on annotations from untrusted servers.